**Simple Chat App: an overview of the demo**

Simple Chat App is a minimal chat application that demonstrates the Claude Agent SDK. It lives in the `simple-chatapp` directory of the GitHub repository anthropics/claude-agent-sdk-demos, and its README describes it as an example app for demonstration purposes.

The application has three layers. The frontend, which runs in the browser, is built with React, Vite and Tailwind CSS. The backend runs on Node.js and combines Express with WebSocket support from the `ws` library. The third layer is the agent, and it has no service of its own: the Claude Agent SDK is integrated directly on the server.

That agent has access to eight tools: Bash, Read, Write, Edit, Glob, Grep, WebSearch and WebFetch. The README links this tool access to one of its production considerations. It suggests moving the SDK into a separate container or service, which provides better security isolation because the agent can use tools like Bash, file system operations and web requests.

Storage is as simple as the rest of the design. Chats are held in memory, so the data is lost when the server restarts. For production use, the README suggests replacing the in-memory `ChatStore` with a database, and it notes that persisting Agent Sessions across restarts also requires persisting and restoring the SDK's conversation transcripts.